**What a Claude Code hook learns about text being displayed**

A hook that rewrites Claude's on-screen text needs to know which turn it is in, which message it is handling, how far along that message is, and what text just arrived. Claude Code supplies this to hooks on the MessageDisplay event. The turn's UUID comes as `turn_id` and the message identifier as `message_id`. Position within the message comes from `index` and `final`, and the fresh text arrives in `delta`. These five are added on top of the common hook input fields.